**Nested virtualization on virtual desktop infrastructure**

Nested virtualization determines whether Claude Desktop's virtual machine can start on virtual desktop infrastructure. The Windows desktops there already run as virtual machines, so the app's own virtual machine starts only where the hosting platform exposes nested virtualization to them. For a Claude for Government deployment, run the Cowork readiness check on one desktop in each pool. Offer Cowork, the agentic workspace in Claude Desktop, and Advanced file analysis in Chat to virtual desktop users only where the check passes.